**Decision guide: which Anthropic Python SDK version an administrator's script needs**

Five releases between 2026-12-14 and 2026-12-22 added features for people who manage organizations, Workspaces, keys and spending. Match the task to the release that introduced it.

**Choose 2.21.0 (2026-12-14) or later** to list Admin API keys, read or update one, filter the API key list by type and principal, or read `key_type`. That release also gave the usage and cost reports chat and session tags and a Claude Meetings value in their product filter, and it added read-only repositories to Claude Tag Bundles.

**Choose 2.22.0 (2026-12-16) or later** to count tokens through the Bedrock client. The same release added IAM user and root user caller types for Amazon Bedrock.

**Choose 2.23.0 (2026-12-18) or later** to filter the usage and cost reports by the Claude Science product. This release also added the value `none` to a Workspace's `safeguards_storage`, the value for zero data retention.

**Expect a removal in 2.24.0 (2026-12-21).** Deleting Admin API keys arrived in 2.21.0, and 2.24.0 removed the endpoint that does it. A script written against 2.21.0 through 2.23.0 that deletes these keys needs that step taken out.

**Choose 2.25.0 (2026-12-22)** to create or rename Claude Tag Bundles, or to work with Bundle credentials and domains.

A script that spans several of these tasks needs the highest version among them. For example, a report that covers both Claude Meetings and Claude Science needs 2.23.0, and a script that also renames a Bundle needs 2.25.0.